**Keeping `/eval-builder` runs comparable**

`/eval-builder` runs are compared with one another when you tune `REVIEW.md`, the file of rules that `/code-review` follows in Claude Code. Three things should stay fixed during that tuning. Disable Claude Code auto-updates, keep using the same model, and leave the test set of pull requests unchanged. For code review evals, the session model has to be one other than Claude Opus 5, such as Claude Opus 5.5. The command is in public beta and needs a Claude subscription.